An organization that isn't on Claude Enterprise cannot drive Claude Tag from scripts or Terraform through the API, because access is limited to Claude Enterprise organizations. For those that qualify, the interface is still in beta, identified by the beta header `experimental-claude-tag-2026-10-21`. Its documented features include read-only mode, which makes claude.ai and Slack refuse most changes made by hand. The interface in question is the Claude Tag API.